# Code review: a per-group connector report

The change under review builds a weekly report from the Claude API's Get Connector Usage endpoint (beta; Claude Enterprise plan; API key with `read:analytics`). It sends seven requests like the one below, one per day, and passes the collected rows to a Python helper.

```
GET /v1/organizations/analytics/connectors?date=2026-06-08&group_by[]=rbac_group_id
```

```python
def org_weekly_users(rows):
    return sum(row["distinct_user_count"] for row in rows)
```

**The request is valid.** `rbac_group_id` is one of three dimensions that `group_by[]` supports, with `product` and `user_id`. Each grouped row carries the requested dimension value as an additional field. Grouped responses paginate through `next_page` exactly as ungrouped ones do, so the caller must still follow the cursor.

**Adding across groups overcounts.** Grouping by RBAC (role-based access control) group attributes a user to every group they held at any point in each covered UTC day. Someone in two groups appears under both. The rows are not an exclusive partition and can total more than the organization-level figure, so that figure should come from an ungrouped request.

**Adding across days overcounts as well.** A person active on Monday and Tuesday is counted twice. Replace the seven calls with one range request using `starting_date`. In that rollup mode the endpoint sums addable counters but never sums a distinct count where it could double-count; `distinct_user_count` is recomputed exactly over the window. Other distinct fields may be approximate (typical error under 2%), null, or, for creation-event counts, an exact per-day sum.

**For a single team, filter.** `filter[]=rbac_group_id:{id}` takes the tagged `rbac_group_...` id or a bare group UUID and applies the same time-of-usage attribution. `filter[]=user_id:{id}` takes a tagged `user_...` id from a response.